**Early output can look like the end of the job**

Your test tool already has some passing results a few seconds in, and it seems helpful to include them in the immediate reply to Claude. Hold them back. Wording that resembles a final outcome can make Claude regard the call as complete while the work goes on. Send that output later, in late results, and keep text from sources you don't control out of the immediate reply as well. In Claude API async tools (for models that support them), that short reply is the call's first running result, marked `"status": "running"`.